**Q: I assume the Operations plugin's status report feature is useless unless I've hooked up my tools first. True?**

Not true. The `/status-report` command in the Operations plugin, from Anthropic's anthropics/knowledge-work-plugins repository, pulls updates from your connected tools or asks you for input, so you can provide the updates manually.

```
/status-report
```

The command generates a status report for leadership covering project updates, KPIs (key performance indicators), risks and action items. If you do connect tools, the categories that enhance status reports are the project tracker, chat and calendar.